**Two rules for a preview consumer on thread streams**

Picture a client with two open connections in a Claude Managed Agents (beta) multiagent session, each to a different subagent's stream:

```
GET /v1/sessions/{sid}/threads/{tid}/stream?event_deltas%5B%5D=agent.message
```

It should keep two accumulators, the client-side buffers that collect incoming text deltas, because the guidance is one accumulator per connection. Each read loop also needs a point at which to stop reading, and the signal for that is the `session.thread_status_idle` event.